**`allowed_hosts` as the fallback for web tools**

`allowed_hosts` sets what `web_search` and `web_fetch` can return in a `limited` Claude Managed Agents (beta) environment when a tool has no list of its own. With no entries, neither tool returns a page or result. This Python environment opens one host:

```python
environment = client.beta.environments.create(
    name="support-agent",
    config={
        "type": "cloud",
        "networking": {
            "type": "limited",
            "allowed_hosts": ["help.example.com"],
        },
    },
)
```

Even if `help.example.com` was added only for `web_fetch`, code in the sandbox can now reach it too.